**Which earlier thinking blocks Claude keeps in context**

With thinking on, Claude reasons before it answers, and the Claude API returns that reasoning in thinking blocks. An application that continues the conversation sends those blocks back in the history. It doesn't have to prune any of them, because each model has a default that sets which blocks stay in the context.

One group of models keeps the thinking from every earlier turn:

- Claude Fable 5.2, 5.1 and 5
- Claude Mythos 5.2, 5.1, 5 and Claude Mythos Preview
- Claude Opus 5.6, 5.5, 5, 4.8, 4.7, 4.6 and 4.5
- Claude Sonnet 5.6, 5.5, 5 and 4.6
- Claude Haiku 5.5

A second group keeps only the thinking of the turn in progress. It consists of Claude Haiku 4.5 and, on platforms that still serve them, Claude Sonnet 4.5, Claude Opus 4.1, Claude Opus 4 and Claude Sonnet 4. For these models, a tool result continues the turn. The first user message that isn't a tool result causes the earlier blocks to be stripped.

Keeping blocks involves a tradeoff. It allows prompt cache hits across a conversation, and it has no negative effect on model performance. The cost is space, since kept blocks take up more of the context window. Turning thinking off doesn't necessarily recover that space: blocks from earlier turns can still remain in the context and be billed as input.

Neither default is fixed. Thinking block clearing overrides the model's default in either direction, so a developer can use it to keep more thinking or less. Progress updates are covered by clearing as well.